A junior analyst covering waste-management companies notices that each firm's investor slides highlight different numbers, which makes her draft comparison hard to read across.

Step 0 of the competitive-analysis skill in Anthropic's anthropics/financial-services repository deals with this before any other analysis. It tells Claude to ask which 3-5 metrics the industry actually runs on, and then to use those same metrics consistently for every competitor in the deck. The skill includes a table of key metrics for SaaS, payments, marketplaces, retail and logistics. Waste management is not in that table, and for an unlisted industry the instruction is to "pick the metrics investors and operators benchmark on." Her deck would settle on a short set of such measures first and apply it to each company alike, so that every profile and comparison uses the same yardsticks.